**`subject_claim` in an issuer entry**

`subject_claim` determines which ID a self-hosted Claude Managed Agents server uses as the caller's subject. Ownership of a resource is recorded as that subject plus the issuer entry's `name`. This matters when an upgrade from 0.17.0 or earlier makes you move an `http://` issuer to HTTPS: the provider, the entry `name`, and the subjects all have to stay as they are. A change to any of them can cut callers off from their resources or let them take over another caller's.